File uploads and downloads in Anthropic's public beta Rust crate `anthropic`, meaning the methods that read from or write to a file, depend on the same Cargo feature as tokio-timed timeouts and retry delays. Projects on the default HTTP client get this feature automatically, because `reqwest` switches it on. A project that builds without `reqwest` and brings its own HTTP client through `transport` does not receive it that way. The feature is called `rt-tokio`.